**Giving Claude guidance across a Bundle's sessions**

Text that should reach Claude in every session able to use a Claude Tag Bundle, a named set of access in Slack, can be stored on the Bundle itself. It is added to each such session's instructions and is capped at 10,000 bytes of UTF-8. An edit affects sessions that start afterward. The field is `instructions` in the Claude API's beta Update Bundle endpoint. It is optional, and an empty string or null removes the text:

```json
{ "instructions": null }
```